Before proposing anything new, Claude needs to see which rollup rules (rules that merge repetitive sub-transactions into one entry per interval) an organization already has in TRES Finance. Each rule's configuration arrives as JSON in a field called `rule`, with keys such as `internal_account_id`, `asset_id`, `platform`, `balance_factor` and `fees`. The tres-rollup-rules skill in the TRES Finance plugin for Claude Code obtains this during inventory through `subTransactionRollupRule`:

```graphql
subTransactionRollupRule { totalCount results { id name interval status startDate endDate createdBy lastSuccessfulRunAt rule } }
```